**Is there a knob for truncating web pages before the model reads them? Claude Managed Agents, Python SDK.**

Yes: `max_content_tokens` on the `web_fetch` entry of the agent toolset. It caps the amount of fetched page content that is included in the agent's context, and it has to be a positive integer.

```python
client = Anthropic()

agent = client.beta.agents.create(
    name="Page Reader",
    model="claude-opus-5-6",
    tools=[
        {
            "type": "agent_toolset_20260401",
            "configs": [
                {"name": "web_fetch", "max_content_tokens": 20_000},
            ],
        }
    ],
)
```

The setting applies to `web_fetch` only, so it doesn't belong on the `web_search` entry. If you configure the agent in the Claude Console, set it in the **Raw** view of the agent's configuration.